**Q: With the HIPAA configuration applied, why would old Code sessions vanish from Claude Enterprise right after a Claude Desktop migration, even starred ones?**

Under the HIPAA configuration, Claude Desktop deletes migrated chats, tasks, and Code sessions that are inactive for more than `cleanupPeriodDays` days (30 by default). Starring gives no protection, and users see no message.

The clock differs by type. Chats and tasks count inactive days from the migration. A Code session counts from its last activity in Claude (third-party), the app on your cloud provider, so sessions already idle that long are deleted at the first check after migrating.

Only the Claude Enterprise copies are removed. The Claude (third-party) data on the computer isn't touched.